A community garden organizer has a photograph of the autumn harvest table and would like a playful graphic for the newsletter showing which vegetables dominate it. She has no spreadsheet, only the picture.

The README of the Claude Financial Data Analyst, a chat-based quickstart app in Anthropic's claude-quickstarts repository, notes that charts and images can be used together. Its own example is seeing what is most common inside a picture by means of a pie chart. Two features of the app make this possible: images are among the supported upload types, and pie charts, meant for distribution analysis, are among the six chart types Claude can generate there. The organizer would upload her photograph and ask in the chat for a pie chart of what appears most often in it.